A language-learning company has two projects on Google Cloud: a staff tool that drafts lesson plans and a tutor chatbot that paying students use. The tech lead wants Anthropic's safeguards on both by Friday.

Enterprise Frontier Safeguards (EFS) on Claude Models on Google Cloud (Anthropic managed) is in beta, and only eligible organizations can get it. If Anthropic hasn't approved the organization, the first step is to apply, so the date depends on that approval.

The two projects also differ. EFS is for an organization's internal use only, which fits the lesson-plan tool. Offering it through the student tutor requires Anthropic to approve the company to offer EFS to its customers.

EFS is available under the company's agreement with Anthropic, such as the Internal use only terms, the Commercial Terms of Service and the Service Specific Terms.